**Stopping an API key from working for now**

An organization may want requests made with a particular Claude API key to be refused while keeping the option to switch the key back on later. Putting the key into the `inactive` status does this: the key is turned off until someone enables it again. The operation is named Disable API Key, and it is a POST request to this path:

```
/v1/organizations/api_keys/{api_key_id}/disable
```